**Questions and Answers on the Leadfeeder Connector for Claude**

**Where is it listed, and what does it claim to show?**
Leadfeeder appears as a connector in the Claude marketplace on claude.com under the line "Find, enrich, and act on the companies on your site". Its listing says that Leadfeeder reveals the companies visiting a user's website, along with how well they match that user's ideal customer.

**Does it have tools for web visit feeds?**
Yes. The connector includes `create_web_visits_custom_feed` and its counterpart `delete_web_visits_custom_feed`.

**Are custom fields covered as well?**
They are, through the pair `create_custom_field` and `delete_custom_field`.

**What is the origin of the business contact data?**
By Leadfeeder's account, it comes from the company's B2B (business-to-business) database, which Leadfeeder says it built from publicly available sources.

**On what legal basis does Leadfeeder process that personal data?**
Leadfeeder cites Art. 6(1)(f) GDPR and says that it relies on its legitimate interests in providing and marketing its services to its users and clients.

**How can a person be removed?**
An individual can write to privacy@leadfeeder.com or visit https://privacycockpit.leadfeeder.com/. These channels serve for requesting removal, and also for objecting to processing and for opting out.

**Where is further privacy information published?**
Leadfeeder directs readers to its Privacy Center, located at https://www.leadfeeder.com/privacy/privacy-center/.